Adding a new child organization to your verification of Anthropic's beta Access Transparency transparency logs means adding another scheduled verifier job, even when you authenticate with a parent-organization key. The jobs share neither an organization identifier nor a saved-progress file: the new child needs its UUID passed on the command line and a state file reserved for it. In `axt-verify` terms, that is one copy per child, with a distinct `--org` and a distinct `--state` path for each.